Halfway through a task, Noor, a site reliability engineer, sees Claude Code running a slow search across the wrong directory. In the past she has closed the whole terminal window to make it stop.

Pressing `Esc` is the direct way. It stops Claude immediately: the running tool call, here the search, is canceled, and Claude waits for her next instruction. She can then name the right directory and continue without starting over.

One exception can surprise her. If she typed messages while Claude was working and they are still queued, Claude Code sends them next after she presses `Esc`, so Claude won't simply sit idle. A single press also differs from a double press, since pressing `Esc` twice rewinds file changes to a previous state using checkpoints.